**Compaction for dialogue-heavy agents**

Compaction distills the contents of a context window into a summary so that an agent can continue when the conversation gets long. It has first-party support in the Claude API and is the context-management primitive worth trying first when dialogue is the primary context of the workload. Compaction is lossy, so watch for specific figures getting summarized away. The summarizer prompt, default or custom, determines what survives. Test the choice on your own agent, because it is a hypothesis and workloads have their own quirks.